**`CLAUDE_CODE_ENABLE_TELEMETRY` and the OTel exporter variables**

`CLAUDE_CODE_ENABLE_TELEMETRY=1` switches on OpenTelemetry (OTel) export for the Claude Agent SDK, which shares the Claude Code runtime. Four more environment variables accompany it: `OTEL_METRICS_EXPORTER` and `OTEL_LOGS_EXPORTER` are both set to `otlp`, `OTEL_EXPORTER_OTLP_PROTOCOL` is set to `grpc`, and `OTEL_EXPORTER_OTLP_ENDPOINT` points at your collector. The export is optional for running an agent.

```bash
export CLAUDE_CODE_ENABLE_TELEMETRY=1
export OTEL_METRICS_EXPORTER=otlp
export OTEL_LOGS_EXPORTER=otlp
export OTEL_EXPORTER_OTLP_PROTOCOL=grpc
export OTEL_EXPORTER_OTLP_ENDPOINT=http://your-collector:4317
```